**Q: In the C# MCP weather sample, the tool methods have an `HttpClient client` argument. How is that client set up, and how does it know the weather API's address?**

The Model Context Protocol (MCP) quickstart registers it as a singleton service in `Program.cs`, on the host builder:

```csharp
builder.Services.AddSingleton(_ =>
{
    var client = new HttpClient() { BaseAddress = new Uri("https://api.weather.gov") };
    client.DefaultRequestHeaders.UserAgent.Add(new ProductInfoHeaderValue("weather-tool", "1.0"));
    return client;
});
```

`BaseAddress` points at the National Weather Service API, and the default headers get a User-Agent with the product name `weather-tool` and version `1.0`. `ProductInfoHeaderValue` comes from `System.Net.Http.Headers`, so add `using System.Net.Http.Headers;` at the top of the file. Tool methods such as `GetAlerts` then declare `HttpClient client` as a parameter.